**`configs` maps member names to settings**

`configs` is the part of the `browser_toolset_20260801` entry, the Claude API's browser use tool, that holds per-member settings. Each key is a member name, and each value accepts `enabled` (whether Claude is offered the member) and `defer_loading` (whether the definition is deferred for tool search). Unlisted members stay at their defaults. The entry also accepts `cache_control` and `allowed_callers`, and the rules it shares with the computer use toolset are the general client toolset rules.

```json
{
  "type": "browser_toolset_20260801",
  "configs": { "read_network": { "enabled": true } }
}
```